**Replacing a hand-pasted background note**

At the start of every Claude chat, freelance translator Yuki pastes a long note copied from her former AI assistant, listing her language pairs, terminology choices and regular clients. Claude's built-in memory import flow is made for moving that context over, and it takes three steps:

1. Export the memory from the current AI service by sending it the prompt that Anthropic recommends.
2. Open the import flow in Claude. In the new memory experience, that is **Settings > Your Claude** (or **Settings > Memory** in the older layout), then "Start import."
3. Paste the exported text into the text box and click "Add to memory."

The flow works on the web and in Claude Desktop on the Free, Pro, Max, Ultra, Team and Enterprise plans. It is experimental, so Claude may not always successfully incorporate imported memories.